**Config has `claude-haiku-4-5-20251001` in prod and `claude-haiku-4-5` in staging. What do they each become for Haiku 5.5?**

Both become `claude-haiku-5-5`. On the Claude API, Claude Haiku 4.5 could be called by two strings, one with a date and one without. Claude Haiku 5.5 has a single fixed model ID, with no date suffix and no separate alias, so your production and staging settings end up identical:

```json
{
  "model": "claude-haiku-5-5",
  "max_tokens": 16000,
  "messages": [{ "role": "user", "content": "..." }]
}
```

Don't append a date to the new ID to mirror your old production value. This ID is the one for the Claude API; Amazon Bedrock uses its own strings for Claude Haiku 5.5, which contain `anthropic.claude-haiku-5-5`.